`[PENDING]` markers, as opposed to `[PLACEHOLDER]` markers, show which fields were still unanswered when someone stopped partway through setting up Anthropic's `regulatory-legal` plugin. They appear in a partial configuration at `~/.claude/plugins/config/claude-for-legal/regulatory-legal/CLAUDE.md`, under a first-line comment that records the stopping point:

```
<!-- SETUP PAUSED AT: [section name] — run /regulatory-legal:cold-start-interview to resume -->
```

Saying "let me come back to this", "stop" or "pause" triggers the save, as laid out in the cold-start-interview skill in the `claude-for-legal` repository.